Parameter propagation matters in an eval hill-climb whenever the Claude-powered app spawns subagents. The settings under iteration (model, effort, prompt) must be confirmed to reach every subagent, and the traces must be confirmed to capture the subagents' turns. Both checks belong before round 1. A knob that silently fails to propagate turns every round spent adjusting it into a no-op.